`ant beta:sessions connect` is a beta-prefixed command of the Anthropic CLI (`ant`) that opens an interactive viewer for a session. The viewer has keybindings, and it presents a prompt for allowing or denying tool calls. Adding the `--web` flag provides a local viewer, which comes with its own rules for its URL and its lifetime.

```
ant beta:sessions connect
```